**Zoom sends one webhook per button click, so my multi-step chatbot handler doesn't need duplicate checks. Correct?**

No, don't rely on that. The team-chat skill in the partner-built Zoom plugin, part of Anthropic's knowledge-work-plugins repository on GitHub, lists repeated delivery as a pitfall of multi-step workflows on the Zoom Chatbot API: webhooks can be delivered more than once. Its advice is to "de-dupe by event ID if available", meaning that when an event carries an ID, you use it to recognize a repeat and skip it. The pattern these workflows follow updates stored state and responds with the next card on each click, so a handler that treats a second delivery as a fresh click would run that step twice.